**What commands do I need to learn to get a status report out of the monday.com plugin in Claude Cowork?**

The plugin is used through ordinary sentences, and its marketplace listing gives the instruction "Ask in plain language." Two of the listing's sample requests are about status reporting. The first looks at late work on a sprint board: "What's overdue on my sprint board - show a status breakdown and flag any blockers". The second reviews a week of work: "Summarize this week's activity on the Product board and flag anything that's stuck". Each one names a monday.com board, says what view of it is wanted, and asks for problem items to be flagged.